**After adding an MCP server mid-conversation, `response.content[0]` isn't my text anymore. What changed?**

The first block is now a tool list. When you add an MCP connector server partway through a Claude Messages API conversation (beta, with `inline-tools-2026-09-15` and one `mcp-client` header such as `mcp-client-2026-09-15`), the response opens with an `mcp_tool_listing` block for every server whose tool list the API fetched. Each such block has `mcp_server_name` and `tools`. Code that assumes text sits at index 0 reads the wrong block, so branch on each block's `type`. In the Python SDK:

```python
for block in response.content:
    match block.type:
        case "mcp_tool_listing":
            print(block.mcp_server_name, [tool.name for tool in block.tools])
        case "text":
            print(block.text)
```